A person whose team plans its work in Shortcut can manage that work by describing what they want to Claude in ordinary language. Stories, epics, iterations, docs and workflows can all be handled this way. The plugin that provides this is named Shortcut, and its page in the Claude marketplace, which carries an "Add to Claude" link, is at claude.com/marketplace/plugins/shortcut.